# Worked example: checking a brand post before it goes to Mastodon

Suppose a brand has drafted an organic Mastodon post that includes a photograph and a chart. Three skills in Mastodon Posts Skills - Automations.app, a Claude marketplace plugin made by Automations.app, apply to a draft like this. What each skill does is given here as the plugin's listing describes it.

**Does the post suit the server?** The `mastodon-instance-norms-review` skill examines whether an organic brand post fits the selected Mastodon server, also called an instance. It looks at the server's local rules, its culture and its moderation expectations. This review comes before any human publication of the post.

**Are the photograph and chart described?** For the media there is `mastodon-media-alt-text`. It writes accurate image descriptions, accessible chart summaries and media notes for Mastodon drafts, so the photograph would receive a description and the chart a summary. In doing so it avoids sensitive details, accessibility omissions and invented visual content.

**Is a warning wanted?** If the brand decides to attach a content warning, abbreviated CW, `mastodon-content-warning-review` drafts one that is accurate and respectful. The skill also keeps four things apart: the CW text itself, sensitive-media treatment, local expectations and true confidentiality boundaries.

At the end, the brand has a fit review, media descriptions and, where wanted, warning text, with the post still in draft form for a person to publish.